# Code review: a Claude Code job that cannot post to the merge request

A teammate submitted this `.gitlab-ci.yml` excerpt for Claude Code for GitLab CI/CD (beta, maintained by GitLab). The job runs, but no comment appears on the merge request (MR).

```yaml
claude:
  stage: ai
  script:
    - >
      claude
      -p "Review this MR"
      --allowedTools "Bash Read Edit Write"
```

**The prompt is fine.** The `-p` flag gives Claude Code its instructions inline, and `claude -p "Review this MR"` is a proper use of it.

**The tool list is incomplete.** When a job can't write comments or open MRs, one thing to check is whether the `mcp__gitlab` tool is enabled in `--allowedTools`. It is absent here.

**The token needs a look.** Confirm that `CI_JOB_TOKEN` has sufficient permissions for this project. The alternative is a Project Access Token with the `api` scope.

**The run has no limits.** Two separate controls exist. The Claude Code flag `--max-turns` caps the back-and-forth iterations, while `timeout` is a GitLab job-level keyword that caps the job's total execution time.

**Conventions are missing.** The repository has no `CLAUDE.md`. That file, placed at the repository root, defines coding standards, security requirements and project conventions, and Claude reads it during runs and follows it.

The revised excerpt, with an example limit of 10 turns:

```yaml
claude:
  stage: ai
  timeout: 30m
  script:
    - >
      claude
      -p "Review this MR"
      --max-turns 10
      --allowedTools "Bash Read Edit Write mcp__gitlab"
```